`ANTHROPIC_VERTEX_PROJECT_ID` and `ANTHROPIC_VERTEX_BASE_URL` are two Claude Code environment variables for Google Cloud's Agent Platform. The first holds the GCP (Google Cloud) project ID that Claude Code's requests to the platform are addressed to. The second replaces the platform's endpoint URL, and you use it for a custom endpoint or when routing requests through an LLM gateway.